An Enterprise member might see Auto selected when opening a new chat in the unified Claude experience, while Claude Code still starts on the model the admin chose. That split comes from the model router, a beta feature. With it enabled, members who have Auto get it as their default in the unified experience instead of the organization or custom role default, and the configured default keeps governing other products.